**I was looking at the Redo plugin for Claude, and my impression is that it's only a connection to Redo's server with nothing else bundled in. Have I got that right?**

No, the Redo plugin contains more than the connection. Its Claude marketplace listing shows three items under "What's included." The first is a connector named Redo, which connects to mcp.getredo.com. The other two are skills. One is redo-analytics, used when a Redo merchant asks for numbers about their store, such as return rates or refunds. The other is redo-process-return, used when a merchant wants to act on a return, for example by accepting or rejecting it. In total, the plugin is one connector plus two skills.